Every outgoing message from a car-rental desk's assistant passes through middleware that adds a final text block with the branch's local time. Requests began failing on turns where Claude read a road-closure page and checked the fleet inventory in parallel.

On such a turn, the Claude API defers `web_fetch`, a server tool that Anthropic runs, until the app returns `tool_result` blocks for its own inventory tool. The assistant turn stays open in the meantime. Any block that follows the results, text included, tells the API the assistant turn is over. A server tool that Claude called directly is then left with an unresolved call, and the API rejects the request with a 400 `invalid_request_error`.

Make the middleware skip messages that carry `tool_result` blocks. If Claude needs the time, deliver it in its own user message after the turn completes.